The Claude Ultra plan is currently available as a monthly subscription only. There is no annual Ultra option at present, so subscribers pay month by month, at $200 per month on the web (mobile pricing may vary by app platform). This differs from the Claude Pro plan, which can be held as an annual subscription.